`/workspace` volumes are at risk when self-hosted Claude Managed Agents on Kubernetes is upgraded from 0.16.0 or earlier. The upgrade can permanently delete the volumes that belong to sessions that were deleted or that were lost in a restore. Copy any files you need from them while the old release still runs.